**Thinking blocks can be removed without a report**

The Messages API may take blocks out of the prompt after a failed binding check whether or not you asked to be told, so a response without a report does not prove the input went through untouched. Reporting is opt-in through a beta header. For models with extended thinking support, an opted-in response always contains `input_transformations`, and an empty array is still returned when no entries apply:

```json
{"input_transformations": []}
```

The header to send is `anthropic-beta: thinking-binding-controls-2026-08-01`.